The manager of a bike rental shop, Hanna, has listed "bikes, customers, rentals" in her app plan and wonders whether three words are enough. For a plan based on `BUILD_PLAN_TEMPLATE.md` from the archived repository anthropics/riv2025-long-horizon-coding-agent-demo, they are not. The `core_data_entities` part asks for a definition of each entity, meaning each kind of thing the application manages. Every entity needs its field names and types, which fields are required and which are optional, its relationships to other entities, its default values, and its validation rules.

The template says to be thorough and gives the reason: the demo's agent uses these definitions to generate schemas, database access patterns, API handlers and UI forms. Hanna would therefore spell out the fields of a rental and how it relates to a bike and a customer.